# Worked example: a self-paced loop in a Claude Code background session

A developer on Linux has a self-paced `/loop` running in Claude Code v2.1.337 and wants it to continue as a background session, a conversation that runs with no terminal attached. Agent view, the research-preview screen behind `claude agents`, is where she will monitor it.

1. **She empties the prompt and presses `←` once.** Agent view opens. That single press was the change in v2.1.337; earlier builds wanted a confirming second press right after clearing the prompt or browsing prompt history.
2. **A `!` shell command she entered during the move is not lost.** Release v2.1.296 made a prompt or `!` command entered at that moment get stopped or left unsent, with the text kept in prompt history. Previously it kept running where she could not see it, a prompt sent right after `←` could execute a second time unseen, and one typed during `SessionStart` hooks disappeared from both the session and the history.
3. **She attaches, looks around, and presses `Ctrl+C` twice at the idle prompt.** She detaches and the loop's pending wakeup survives, as v2.1.295 arranged. Before it, the first `Ctrl+C` could end the loop unannounced.
4. **She exits agent view while no supervisor is running.** The supervisor restarts session processes, and on macOS and Linux v2.1.295 stopped the exiting `claude agents` from starting a new one. Agent view can print a notice that running sessions stop in about a minute, so she runs `claude agents` again.
5. **Later she attaches and presses `Esc` at the idle prompt.** The loop stops and `Pending wakeup cancelled` appears. Before v2.1.295, `Esc` did not stop a loop backgrounded with its session.